**Code review: a "cleanup" helper that runs before every send**

This Python helper prepares history for Claude API calls to Claude Opus 5.5. That model has preserved thinking: the `signature` on a `thinking` block records everything sent before it, and the API checks the record on replay.

```python
def clean(messages):
    out = []
    for m in messages[-40:]:                               # A
        blocks = []
        for b in m["content"]:
            if b["type"] == "text" and b["text"].startswith("<reminder>"):
                continue                                   # B
            if b["type"] == "thinking":
                if not b["thinking"]:
                    continue                               # C
                b = {**b, "thinking": b["thinking"][:500]} # D
            blocks.append(b)
        out.append({**m, "content": blocks})
    return out
```

**A.** This slice is a sliding window. From the forty-first message on, it removes history that was already sent. Keep-last-N logic, client-side summaries, micro-compaction of old tool results, media caps and context-length recovery after an error deserve the same scrutiny. If a summary replaces the slice, state whether any turns follow it verbatim, because that determines the fix recipe. The API's own threshold compaction and context editing never count as edits.

**B.** The reminder was appended to a user turn for a single request and is stripped on the next. That rewrites a sent message. One-request status lines and token counts behave the same way, whether they are removed or rebuilt.

**C.** Empty `thinking` text is the default, and the `signature` holds the reasoning, so this branch filters out meaningful blocks. Filtering or reordering `thinking` and `redacted_thinking` blocks is a known source of breaks.

**D.** Truncating the text modifies the block, and a modified thinking block is a 400 error of its own. Re-wrapping the text has the same result.

Requested change: replay already-sent messages unchanged, with thinking blocks verbatim, and append new content after them.